**Reference expansion in Claude API tool search**

The Claude API's tool search tool lets Claude find tools on demand instead of reading every definition at the start. It is stable on supported models such as `claude-opus-5-5`. A tool marked `defer_loading: true` stays out of the context window until a search discovers it. The search answers with a `tool_reference`, a small block that holds only a tool's name:

```json
{ "type": "tool_reference", "tool_name": "get_weather" }
```

Expansion is the step in which the API replaces that pointer with the full tool definition before Claude sees it. Four properties of expansion shape how an application is built.

First, examples travel with the definition. If a deferred tool carries `input_examples` (tool use examples), the API expands them together with the rest of the tool at discovery, so the two features are compatible.

Second, expansion covers the whole conversation history and not only the latest turn. A tool discovered early remains callable in later turns, and Claude needs no new search to reach it.

Third, a reference can only be expanded from a definition that the request itself contains. When a `tool_reference` names something absent from the `tools` array, the API answers with HTTP 400 and an `invalid_request_error` such as "Tool reference 'unknown_tool' not found in available tools". The remedy is a complete entry (`name`, `description`, `input_schema` and `defer_loading: true`) for every tool that a search could surface.

Fourth, expansion isn't limited to Anthropic's built-in search. A developer can define a client-side search tool that returns `tool_reference` blocks, and the API expands those in the same manner. That route suits retrieval methods that the built-in regex and BM25 variants lack, such as embedding-based retrieval or semantic search.